Before a quarterly review, Henrik audits the model names scattered across his company's C# services. Some were chosen long ago by people who have since left, and he wants a list of the ones that are on their way out so that he can plan replacements.

The release history of the Anthropic C# SDK records three deprecation steps in the first half of 2026. Version 12.8.0 (2026-02-19) deprecated `haiku-3`. Version 12.15.0 (2026-04-14) marked Sonnet 4 and Opus 4 as deprecated. Version 12.26.0 (2026-06-05) marked Claude Opus 4.1 as deprecated. Henrik searches the code for those four models and puts every match on his migration list. Services pinned below 12.26.0 get a manual check, because their SDK version predates the Opus 4.1 deprecation mark.